A mobile developer keeps one conversation open in VS Code across several days and cannot tell which answer came when. He also pointed the extension at a custom configuration folder using a relative path, and the value is not being applied.

Claude Code 2.1.284 addresses both in VS Code. It added the "Claude Code: Show Message Timestamps" setting, which is off by default. Once he turns it on, a time appears above each prompt and response, with a date line where the day changes.

The same release changed `CLAUDE_CONFIG_DIR` in the `claudeCode.environmentVariables` setting to apply only when it is an absolute path. His relative path fails that condition, so he replaces it with the full path. The release also passes the variable to terminals that continue the chat.